**Is a follow-up message needed after giving a session more budget?**

No extra message or restart call is needed for work that stopped only because a Claude Managed Agents (beta) session hit its spending cap. One accepted change to the budget, or its removal, is enough to set that work going. A client watching workflow runs sees each budget-paused run report `workflow_run.status_running`, although a run paused by an interrupt remains as it was. The single step that does all this is a session update carrying the new or removed `budget`.